**Q: What kinds of things can a Notion object live under?**

The Notion API reference in the notion-api skill, part of Anthropic's claude-tag-plugins repository, lists five parent types. An object's `parent` field takes one of these shapes:

```json
{"type": "data_source_id", "data_source_id": "..."}
{"type": "database_id", "database_id": "..."}
{"type": "page_id", "page_id": "..."}
{"type": "block_id", "block_id": "..."}
{"type": "workspace", "workspace": true}
```

In order, they mark a page that is a database row, a data source inside its container database, a sub-page or inline database, a block nested under another block, and a top-level object. The `workspace` type is read-only, so the API can't create anything there.